# Worked example: two domain lists in a Claude Managed Agents session

A team builds a research agent in Claude Managed Agents with the `web_search` and `web_fetch` tools. Two parties restrict where it can go.

- On the **Capabilities** page of the Claude Console, an organization admin blocks `forum.example`, both in the web fetch domain settings and in the web search domain restrictions.
- On each of the agent's two tools, the developer sets `allowed_domains` to `docs.example` and `forum.example`.

**Fetching a page on `docs.example`.** The organization does not block it and the tool's list allows it, so the URL passes both checks.

**Fetching a page on `forum.example`.** The developer allowed it, but `web_fetch` also follows the organization's restrictions, and the URL fails there. An entry on the tool cannot override the organization's list.

**Fetching a `docs.example` link that redirects to `other.example`.** The redirect target must clear both lists as well. It is missing from the tool's `allowed_domains`, so it does not pass.

**Running a search.** Suppose matches exist on all three domains. The agent receives only those from `docs.example`, since a result must be allowed by the organization's restrictions and by the `web_search` tool's `allowed_domains` or `blocked_domains` list. Sessions have honored the organization's search domain restrictions since October 14, 2026, and its **Allow web search** setting since October 6, 2026.

**After the admin switches web fetch off entirely.** Domain lists no longer decide the outcome for fetching: each `web_fetch` call hands the agent an error result. The team's separate Messages API script, which includes the web fetch tool, fails with a 400 error instead.